On Claude Models on Google Cloud (Anthropic managed), the Claude Console handles workspace management and encryption key setup. Workspaces are managed in the Console, and customer-managed encryption keys (CMEK) are registered, verified and attached in the Console as well. Most endpoints of the Admin API, Anthropic's interface for managing an organization in code, are not offered on this platform, and an Admin API key does not work on it.